**Remote Microsoft 365 connector, Claude Desktop on 3P: what admin role do I need, and what's the overall process?**

You need a Global Administrator or a Cloud Application Administrator in your Microsoft Entra tenant. With that role, setup of this Anthropic-hosted connector runs in four steps:

1. Consent to Anthropic's connector app in your tenant.
2. Register a desktop client app in your tenant, which Claude Desktop signs in as.
3. Send Anthropic your tenant ID and client ID so that it can add them to its allowlist.
4. Configure Claude Desktop with the connector.

The consent in the first step also approves write permissions for every user in the tenant. If you want the connector read-only or want writes limited to specific users, revoke the write scopes before deploying the configuration.